**Syncing state and signals between participants**

Keeping game state synchronized, sending custom control messages, sharing real-time collaboration data and carrying application-specific signaling all require participants to exchange data of the application's own design. In the Zoom Video SDK, the feature that provides this exchange is the command channel. These four purposes are the ones listed by the "Command Channel" Windows example of the Zoom plugin in Anthropic's knowledge-work-plugins GitHub repository.